An internal tools builder, Rafael, wanted his research bot to check with a person before using one of its tools. He edited the agent config, and now a conversation is frozen on the message "The agent asked for an approval this bridge doesn't handle".

In the Chat SDK × Claude Managed Agents quickstart, the bridge is the server code that forwards a Managed Agents session's messages to the browser. It has no approval surface. If the agent config includes an `always_ask` tool or a custom tool, the session stays parked, waiting for a confirmation that the bridge cannot collect.

Rafael can fix the config by switching to `always_allow`, or he can build the `user.tool_confirmation` round-trip himself. Either way he must then start a new chat, because the stuck conversation stays stuck.